The GitHub proxy in an Anthropic-hosted Claude Tag environment limits three kinds of access to the repositories that an admin granted to the Slack channel: GitHub API requests, source archive downloads, and anything in a private repository. For a repository the session doesn't have, the proxy refuses them. One exception matters: git may still be able to clone public repositories that an admin didn't grant, using no credential.